Teachers upload a spreadsheet of reading links to a lesson-planning app, yet the agent opens none of them. The developer has the agent print the file with `bash`, and nothing changes.

Both attempts run into one rule of Claude Managed Agents (beta): `web_fetch`, the built-in page-fetching tool, opens a URL only after it has appeared through an accepted source. A file attached to a user message is not one, and neither is output from `bash` or the other sandbox tools. The system prompt, the agent's configuration, Claude's own output and MCP tool results are also excluded. An `allowed_domains` entry is configuration, so listing a site there does not make its URL count as having appeared.

The fix belongs in the application. It should read the links from the spreadsheet and send them in the text of a user message.